**Q: Why does the corporate-legal plugin want my old issues memo and consents during setup?**

They are seed documents, meaning material from your own practice that the plugin learns from. In Anthropic's corporate-legal plugin, the issues memo, minutes, consents and org chart you share during the cold-start interview drive format extraction. The cold-start-interview skill warns about the cost of letting them slip by: skipping silently means every future output will be in a generic template instead of your house format. You can still decline one by saying "skip for now," and Claude is told to flag that gap in your practice profile so you can fill it later.